**Extending a basic Claude API agent**

Domain-specific tools, performance optimization and custom response handling are all things that a developer can add after starting from a basic agent foundation. A starting point of that kind, which covers the fundamentals and by its README's own account stays deliberately unopinionated, is the backbone offered by the `agents` project in the GitHub repository anthropics/claude-quickstarts.